A market-research agent is reading web pages, but its developer finds no matching requests in the outbound logs of the server that runs the agent's commands. She set up a self-hosted sandbox and expected every lookup to leave from that machine.

In Claude Managed Agents (beta), the web search and web fetch tools run on Anthropic's side, not in the sandbox. This holds for an Anthropic-managed cloud environment and for a self-hosted sandbox alike. Her worker, the program that runs on her infrastructure, handles bash and file tool calls and any custom tools it serves, and those follow her own network policy. Searches and fetches through the two web tools don't execute on her hosts. To limit them, she should look to the Managed Agents domain restrictions for web search and web fetch.